The `respond` call in Anthropic's Python SDK sends an organization's finding on a Safety Case through the beta Safety Cases API. It takes the case ID first, then `determination` and, for a violation, `policy_categories`. The client authenticates with the admin key stored in `ANTHROPIC_ADMIN_KEY`.

```python
client = anthropic.Anthropic(api_key=os.environ["ANTHROPIC_ADMIN_KEY"])

case = client.beta.compliance.review.cases.respond(
    "rvc_01Hq3Zt8KpWv5NcR2yLbXs7D",
    determination="violation",
    policy_categories=["cyber"],
)

print(case.status.type)
```

The last line prints the status of the returned case. Running this closes the Safety Case, and the response can't be changed later.